A payroll software vendor has just deployed a job that sends Security posture activities from the Compliance API Activity Feed to its SIEM (security information and event management system). The job exits cleanly but has stored nothing, and the engineer cannot tell whether it works.

An empty `data` array is valid: for these activities the feed stays empty until an attestation is made or changed. So the test begins by creating one.

1. Have someone attest to a security control, meaning record a statement about one recommended setting or practice.
2. Run the read loop against `GET /v1/compliance/activities` until it stores the new `org_security_control_attestation_updated` activity. Several runs may be needed, because these activities can become queryable late.
3. Run the loop again and confirm it does not store that activity a second time.

The last step exercises deduplication on `id`, which is required because the 4-hour look-back windows of consecutive runs overlap.